Each public name in a client library has to be supported from the moment it exists, so a helper, constant or option that only the SDK itself uses should stay private, even when exposing it would be convenient. Leaving a name undocumented does not make it private if users can reach it without a private or internal name. These language-independent rules, where "helper" means hand-written public code on top of the generated client, come from `CLAUDE.md` in Anthropic's `anthropics/anthropic-sdk-typescript` repository.